**Set up Claude Tag** is the title of a page that appears at `claude.ai/admin-settings/claude-tag` when the signed-in account can't run Claude Tag setup. It carries two buttons, **View setup guide** and **Go to chat**. Someone on a personal account (Free, Pro, Max, or Ultra) has to start a Team or Enterprise plan first. Someone in a Team or Enterprise organization should ask an Owner to run setup. A workspace switcher on the page means the account also belongs to another Team or Enterprise organization; switch to that one and retry.